Before each experiment, Diego makes a second directory by hand, creates a branch for it, moves into it, and only then launches Claude Code. He does this so that trial changes to his authentication code stay away from his main checkout.

Claude Code's `--worktree` flag does this in one step. Given a name, it creates a git worktree, which is a separate working directory with its own files and branch, and starts Claude inside it:

```bash
claude --worktree feature-auth
```

The short form of the flag is `-w`. By default, the new directory goes under `.claude/worktrees/<name>/` at the repository root, and the new branch is called `worktree-<name>`. Diego's command therefore produces `.claude/worktrees/feature-auth/` on the branch `worktree-feature-auth`, so he knows where to find both the files and the branch afterward.